**Seven `workflow_run` event types and their meanings**

Workflow runs in Claude Managed Agents produce seven event types. `workflow_run.created` says a run was created. `workflow_run.status_running` and `workflow_run.status_idle` say it is running or idle, and `workflow_run.status_ended` says it ended and includes `result`. `workflow_run.phase_started` and `workflow_run.phase_ended` mark the boundaries of one of the run's phases. `workflow_run.error` has two uses: the server reports an error of a run with it, and also a start that it refused.